Two to seven minutes is enough time to finish any single lesson in Claude Academy's beta course for life scientists. The format is mainly practical: for most lessons, the learner works through an exercise directly in Claude. This short, hands-on structure runs across the 40 lessons of AI Fluency for Scientists, which add up to about 3 hours.